**My understanding is that Apollo's `/apollo:prospect` skill keeps a person's location separate from the company's location. Right?**

Yes. When the skill in the Apollo plugin parses your ideal customer profile (ICP) description, it builds person filters apart from company filters. On the person side there are three: job titles map to `person_titles`, seniority levels map to `person_seniorities`, and person locations map to `person_locations`. Where a company is based belongs to a different field, `organization_locations`, among the company filters. Title and seniority are likewise distinct filters, so each is drawn from your description into its own field.